**Q: Our company turns off local MCP servers. One of our plugins ships its own local server, and a hook of ours checks actions through it. I assumed plugin servers were exempt in Code sessions. Are they?**

Most of them are not exempt. Claude Desktop v18.57950.1 (2026-12-08) changed plugins in Code sessions: where your organization turns off local MCP servers, most plugins' local servers don't start, and the session says so.

Your hook is the case that the release warned about. Any hook that checks actions through such a server needed changing before the update. If your computers already run that version or a later one, change the hook now so that it doesn't depend on the plugin's local server.